Hand-checking the headline score is written into the plan of `/claude-api hillclimb`, the workflow for improving a Claude-powered app on a fixed eval. The headline score is the number that will be reported, and the manual cross-check recomputes it from raw per-case results. It is a scheduled step and does not depend on a lucky catch. Until it has been done, a result that looks too good to be true counts as a measurement bug.